Nadia resumed yesterday's Claude Code conversation, set the permission mode she wanted for today, and then decided to go back to a prompt from the previous afternoon. Out of habit, she prepared to check and reset the mode by hand afterwards.

That step is mostly unnecessary since Claude Code 2.1.354, released December 21, 2026. It changed `/rewind` to keep the current permission mode when the chosen prompt comes from before a resume or before a `/branch`. Nadia runs `/rewind`, picks yesterday's prompt, and continues in the mode she set this morning.

One exception remained. If the prompt she picks was a plan mode prompt, rewinding to it still turns plan mode on. When Nadia goes back to the message where she and Claude were planning the work, she should expect to land in plan mode.